# How to troubleshoot a failing MCP login in Claude Code

These steps come from the MCP authentication reference in the plugin-dev toolkit, and they apply when a plugin's Model Context Protocol (MCP) server rejects a token.

**1. Confirm that the token exists.** For a "token not found" problem, print the variable, and set it if the output is empty:

```bash
echo $API_TOKEN
export API_TOKEN="your-token"
```

**2. Check the header format.** The value needs the `Bearer ` prefix. `"Authorization": "Bearer sk-abc123"` is correct, while `"Authorization": "sk-abc123"` is wrong.

**3. Read the status code.** With 401 Unauthorized, check four things: that the token is set correctly, that it hasn't expired, that it has the required permissions, and that the header format is right. With 403 Forbidden, the token is valid but lacks permissions. Review its scope and permissions and verify the workspace or tenant ID. Admin approval may also be needed.

**4. Test authentication on its own.** Call the server directly with the same token. The reference's example uses a health path, and a working setup should return 200 OK:

```bash
curl -H "Authorization: Bearer $API_TOKEN" \
     https://api.example.com/mcp/health
```

**5. Watch Claude Code in debug mode.** Start it with:

```bash
claude --debug
```

In the output, look for authentication header values (these appear sanitized), the progress of any OAuth flow, token refresh attempts and authentication errors.